The maintenance export in Anthropic's Claude for Manufacturing plugin is a CSV file from the plant's CMMS (maintenance system), encoded in UTF-8, comma-delimited, with a header row and quoted text fields. Its name carries the day of export:

```
cmms_maintenance_<YYYY-MM-DD>.csv
```

It lands in the plant's export folder beside the MES files. The cadence is nightly, arriving by 02:00 local time, or whatever cadence the MES files use.